**Eligible is a status with work remaining**

Seeing **Approved** with a **Finish setup** button in Anthropic's Verification Portal tells an administrator that the company may proceed. It doesn't mean that anything has been switched on. The terms still need accepting, and a workspace still needs setting up. Only when both are complete is Enterprise Frontier Safeguards, which is in beta, actually on. This sequence applies on Claude Platform, Claude Platform on AWS and Claude Models on Google Cloud (Anthropic managed).